During a copy review before launch, a partner scans its interface text for ways of referring to Claude that must be removed. If the product integrates Claude Managed Agents, which is in beta, four strings fail the review: "Claude Cowork", "Claude Cowork Agent", "Claude Code" and "Claude Code Agent". Anthropic's branding guidelines place all of them under what is not allowed, and they expect the product not to appear to be Claude Code, Claude Cowork or another Anthropic product.